**Porting Claude Tag code between SDK languages**

Moving Slack configuration code from Java to PHP changes one letter in the environment setting: Java writes `environmentId`, while PHP writes `environmentID`. The two languages agree on `guestPolicy` and `replyMode`. C# and Go share one capitalized set: `Enabled`, `Instructions`, `Model`, `EnvironmentID`, `GuestPolicy` and `ReplyMode`. All of these spellings refer to `enabled`, `instructions`, `model`, `environment_id`, `guest_policy` and `reply_mode` in the Claude Tag API, a beta limited to Claude Enterprise organizations.